**Waiting time for long documents, and how to shorten the total**

A wait of as much as one minute is possible when Claude summarizes a long, token-heavy legal document. For 120 such documents processed strictly in sequence, that adds up to as much as two hours. The total drops when several requests are in progress together, within the ceiling that Anthropic's rate limits set for the Claude API. This deployment practice for large collections is known as parallelizing API calls.